**Where a design's content goes when it is sent to another app**

Two parties receive a design's content when a user of Claude Desktop on third-party (3P) copies it to an app such as Miro: the organization's inference provider and the destination app. The inference provider gets it because Claude receives the design as a file, in the adjacent chat or task or in a new task, and reads it. The destination app gets it because Claude builds a copy there by calling the connector's tools, and the connector's tool permissions that the organization set govern every call. This is the flow behind **Export > Send to**, available from version 20.10192.0.